A newly promoted operations manager at a furniture maker looks after suppliers, written procedures, process changes and capacity forecasts. He has been typing a fresh prompt into Claude for each of these jobs and would like something ready-made to begin from.

The Operations plugin for Claude fits this spread of work. It is meant to optimize business operations, and it covers vendor management, process documentation, change management, capacity planning and compliance tracking. It ships with the `/risk-assessment` skill and other operations skills, among them `/vendor-review`, as a starting point. He adds the plugin and opens the skill that suits the job: `/risk-assessment` to identify, assess and mitigate operational risks, or `/vendor-review` to evaluate a vendor. Where an admin manages plugins, the Operations plugin may not be available to him yet.